Autocomplete has been no help to the developer of a ski-resort trail-conditions bot. He registered and checked the resort's own encryption key through `client.organization.external_keys`, and he keeps looking in that same group of methods for the step that ties the key to a workspace.

In the Claude Platform Admin API, attaching a customer-managed encryption key (CMEK) is done by updating the workspace. With the Python SDK, he passes the workspace ID and sets `external_key_id` to the key's ID:

```python
client = anthropic.Anthropic()

workspace = client.organization.workspaces.update(
    "<workspace-id>", external_key_id="ekey_<id>"
)

print(f"id: {workspace.id}")
print(f"external_key_id: {workspace.external_key_id}")
```

The workspace object that comes back reports the attached key's ID in `external_key_id`, so he can compare it with the ID he sent. He should confirm both IDs before running it, since the attachment can't be undone and Anthropic can't recover protected data if the key is deleted.